A migration plan at a weather-alerts service would move its forecast-summary calls from the Claude API to a cloud provider, with Amazon Bedrock and Claude Models on Google Cloud (Google managed) as the two candidates. The developer's checklist includes a line about keeping the records that show when Anthropic employees view prompts.

Those records come from Access Transparency, which gives eligible customers `anthropic_access` activities in the Compliance API Activity Feed. Neither candidate carries them over. Both are partner-operated platforms, and Access Transparency does not cover them. For traffic sent there, she should refer to each platform's own transparency controls.

One naming detail matters when she compares options. The exclusion names the Google managed version of Claude Models on Google Cloud. Claude Models on Google Cloud (Anthropic managed) is listed separately, among the platforms where Access Transparency can be turned on.